Sessions can lose files they still depend on when self-hosted Claude Managed Agents 0.17.0 or earlier runs on Kubernetes with a retention value greater than zero. The setting behind this is `dispatcher.retentionDays`, and the safe value is `0`. The old release has to receive the change ahead of the upgrade, so teams that deploy through Argo CD or a comparable tool should roll it out there. Paused agents extend the wait: the setting stays `0` until the sessions of each paused agent have run once more.